The You.com Agent Skills plugin, found in the Claude plugin marketplace on claude.com, organizes its skills around five areas: search, contents, research, finance, and integration discovery. Alongside these, it carries guidance on MCP, ARD, API keys, OAuth, and MPP/x402 payments, according to the plugin's listing.